# Briefing: Four Session Types in the Claude Managed Agents API for Amazon Bedrock

Several types in the beta Claude Managed Agents API for Amazon Bedrock are defined as a short, fixed set of alternatives. Four of them are summarized here.

**Delta type.** `BetaManagedAgentsBedrockDeltaType` is one of two string values:

```
BetaManagedAgentsBedrockDeltaType = "agent.message" or "agent.thinking"
```

**Initial events.** `BetaManagedAgentsBedrockSessionInitialEventParams` covers an event that a session receives immediately after creation. Its one form is `BetaManagedAgentsBedrockUserMessageEventParams`.

**Multiagent configuration.** `BetaManagedAgentsBedrockSessionMultiagent` is the resolved multiagent orchestration configuration as returned on a session. It also has one form, the `BetaManagedAgentsBedrockSessionMultiagentCoordinator` object, which describes a coordinator topology with full agent definitions for each roster member. The object has two fields:

```
type: "coordinator"
agents: array of BetaManagedAgentsBedrockSessionRosterEntry
```

The `agents` array is the roster: the full `agent` definitions that the coordinator may spawn as session threads.

**Sandbox resources.** `BetaManagedAgentsBedrockSessionResource` is a resource of a session's sandbox as API responses return it. It has four alternatives:

- `BetaManagedAgentsBedrockMemoryStoreResource`
- `BetaManagedAgentsS3MountResource`
- `BetaManagedAgentsS3ObjectResource`
- `BetaManagedAgentsSandboxPathResource`

Only the memory store type has `Bedrock` in its name; the names of the S3 mount, S3 object and sandbox path types begin with `BetaManagedAgents` and omit it. Code that reads a session's resources from a response can meet any of the four.